Five order-by values are listed for the Claude API's beta organization analytics endpoint "Get Token Usage By Dimension", which is called with GET `/v1/organizations/analytics/usage`. They are `"output_tokens"`, `"requests"`, `"time"`, `"total_tokens"` and `"uncached_input_tokens"`. Each is written as a lowercase string, with underscores in the multi-word ones. Together they make up the full set of possible values for the type called `BetaAnalyticsUsageOrderBy`.